**Can I create a workspace from a script? A working curl example would help.**

Yes. Send a POST to the Claude API's beta Create Workspace endpoint:

```bash
curl https://api.anthropic.com/v1/organizations/workspaces \
    -H 'Content-Type: application/json' \
    -H 'anthropic-version: 2026-10-21' \
    -H "Authorization: Bearer $ANTHROPIC_API_KEY" \
    -d '{
          "name": "Workspace Name",
          "display_color": "#6C5BB9",
          "external_key_id": "ekey_01SDCCSbTxrXDpWc1phhtcfK",
          "tags": {
            "env": "prod",
            "team": "platform"
          },
          "user_profile_id": "uprof_01SDCCSbTxrXDpWc1phhtcfK"
        }'
```

The `name` takes 1 to 255 characters, and the optional `display_color` is a hex color shown in the Anthropic Console. Be careful with the optional `external_key_id`, which attaches a customer-managed encryption key (CMEK). It requires CMEK to be enabled for your organization, and an attached key can't be detached or replaced. With a user profile attached, every inference request through the Workspace must name that profile.